To match team conventions, a developer at a real-estate listings site renames the Anthropic storage stack `listings-ai-storage`. The deploy stops with an error mentioning `Fn::Select`.

For the Enterprise Frontier Safeguards (EFS) CloudFormation template, that error signals a stack name other than `anthropic-storage-<RoleDigest value>`, where `RoleDigest` is the 20-character value that makes the role names unique. The failed attempt changed nothing. The remedy is to put the right digest in both places, `--stack-name` and the `RoleDigest` entry under `--parameter-overrides`, and rerun. An existing stack with some other name cannot take this file; leave it as it is and contact Anthropic.

A different repair applies if a stack was created with the wrong `RoleDigest` and **Test setup** in the Claude Console has not yet passed. In that case the developer deletes the stack and its unused bucket, then deploys again.